**PagerDuty Pre-Commit Risk Score: An Overview**

PagerDuty Pre-Commit Risk Score is a plugin made by PagerDuty and listed in the claude.com plugin marketplace. Its input is the pre-commit diff, meaning the set of code changes that a developer has made but has not yet committed. The plugin scores that diff against PagerDuty incident history so that deployment risk comes to light before the code ships. A PagerDuty API key is required to use it.

The work is done through one command, `/risk-score`. According to the plugin's marketplace listing, the command does four things:

1. It maps the repo to a PagerDuty service.
2. It checks for active incidents.
3. It analyzes 90 days of incident history.
4. It identifies correlations between the areas being changed and the areas that have caused past incidents.

These functions bring together two kinds of information. One is the code change itself, and the other is the incident record held in PagerDuty, covering both what is active now and what happened over the 90-day window.

The result is a structured risk assessment with four parts. The first is a score on a 0-5 scale. The second is incident context. The third is a set of structural risk signals, which the plugin identifies in the diff. The fourth is actionable recommendations. A developer therefore receives supporting material alongside the number, and receives it while the changes are still uncommitted.